When an error message needs drafting, an empty state needs wording, or a call to action (CTA) or bit of microcopy needs a second look, Claude Cowork has a command for the job. It belongs to the Design plugin and is called `/ux-copy`. Both writing and reviewing are in its scope. Access follows the plugin, so a user whose admin manages plugins may not have it yet.